A solo developer is setting up a recipe-scaling agent on a Kubernetes cluster. His very first install of the server fails, and he spots a mistyped database address in the values file. He corrects the address and is about to rerun the same command.

Self-hosted Claude Managed Agents calls for one step in between. When a first `helm install` fails, run `helm uninstall` for that release before installing again. His failed release is named `cma-server` and is in the namespace `cma-server`, so he uninstalls that one. He then repeats the install from the top directory of the extracted release archive:

```bash
helm install cma-server kubernetes/server/chart --namespace cma-server -f cma-server-values.yaml --wait
```

If the first install of the sandboxes chart failed instead, the release to uninstall would be `cma`, in the namespace `cma`.